**I assumed a FHIR search just returns a plain JSON array of matching resources. Is that so? And what sits at `/metadata` and the root path?**

A search does not return a plain array. In the fhir-developer skill from Anthropic's Claude for Healthcare plugin, search is a GET on the resource type with query parameters, and the result is a Bundle resource with `type: "searchset"`. The other two endpoints are in the same list:

```
GET    /[ResourceType]?param=value  # Search (returns Bundle)
GET    /metadata                    # CapabilityStatement
POST   /                            # Bundle transaction/batch
```

`GET /metadata` returns the CapabilityStatement resource. `POST /`, sent to the root path, is how a client submits a Bundle as a transaction or a batch.